Where does a Go developer set the content mode for the OpenTelemetry traces that the Anthropic SDK produces? It is set in the call to `anthropic.NewClient`, alongside any other client options such as a tracer provider. The Anthropic Go SDK calls this option `option.WithOpenTelemetryTracesContentMode`, and it accepts a mode value like `option.OpenTelemetryContentModeContent`:

```go
client := anthropic.NewClient(
    option.WithTracerProvider(provider),
    option.WithOpenTelemetryTracesContentMode(option.OpenTelemetryContentModeContent),
)
```